# Building an answer log that credits the right Claude model

Suppose a team compares answer quality by model and needs each log line to name the true author. Their Python app requests `claude-opus-5-6` with server-side fallback, which retries a refused request on another model within one call. The feature is in beta on the Claude API and on Claude Models on Google Cloud (Anthropic managed). Because the author can change while a response is streaming, the logger has to watch for the handover.

```python
client = anthropic.Anthropic()

stream = client.beta.messages.create(
    model="claude-opus-5-6",
    max_tokens=1024,
    fallbacks="default",
    messages=[{"role": "user", "content": "How do I prevent buffer overflows in C?"}],
    betas=["server-side-fallback-2026-07-01"],
    stream=True,
)

model = None
parts = []
for event in stream:
    match event.type:
        case "message_start":
            model = event.message.model
        case "content_block_start":
            block = event.content_block
            if block.type == "fallback":
                model = block.to.model
        case "content_block_delta":
            delta = event.delta
            if delta.type == "text_delta":
                parts.append(delta.text)
                print(delta.text, end="", flush=True)
        case "message_delta":
            if event.delta.stop_reason == "refusal":
                parts.clear()
            print(f"\n{model} {event.delta.stop_reason}")
```

The request combines `fallbacks="default"`, the beta header in `betas`, and `stream=True` on `client.beta.messages.create`. Visible text comes from `content_block_delta` events whose delta type is `text_delta`; the loop prints each piece and also stores it in `parts`.

The `fallback` branch changes only `model`. It leaves `parts` intact, since the model taking over carries on from the text already delivered.

On `message_delta`, the loop reads `event.delta.stop_reason` and writes the log line with the tracked model. The list is emptied when that reason is `refusal`, because no model answered. Clearing `parts` does not erase what was printed, so an interface that displayed the text should discard it there as well.